**Seeing a Desktop session from a phone or browser**

A Claude Code session that runs on your own machine or over SSH from the Claude Desktop app can be listed elsewhere: at claude.ai/code, and in the Claude apps on any device that is signed in to the same claude.ai account. The listing depends on the session being connected, by you or automatically at startup. If a local or SSH session is missing from another device, check whether it has been connected through Remote Control.